**Checklist please: what does my service have to check on `CLAUDE_CODE_SESSION_ACCESS_TOKEN`?**

For sessions in a Claude Code self-hosted environment (public beta on Team and Enterprise plans), there are seven steps:

1. Confirm the value starts with `sk-ant-cc-`, then strip that prefix.
2. Verify the signature against Anthropic's published keys, allowing only ES256, ES384, or ES512.
3. Require the issuer `iss` to be exactly `ccr`.
4. Require the audience array `aud` to contain your `ccpool_...` environment ID.
5. Require `ccr:role` to be exactly `session_worker`.
6. Reject the token if `exp` is in the past.
7. Read the creator's identity from the `act` claim.

A failure in any of the first six means the token is rejected.